Before each festival season, the developer of a ticketing app switches a dormant credential back on so the seasonal chatbot can call Claude again. The automation, which authenticates with an API key, is refused. The developer then tries updating the credential's status field instead, hoping that route is treated more loosely.

Both routes are treated the same way. In a Claude Console organization, enabling an API key through the Admin API is a sensitive action because it changes who has access. The first form is the dedicated endpoint:

```
POST /v1/organizations/api_keys/{api_key_id}/enable
```

The second is an update to the key, `POST /v1/organizations/api_keys/{api_key_id}`, with this body:

```json
{"status": "active"}
```

By default, no API key may perform sensitive actions. The seasonal automation should send either request with a short-lived access token that has the `org:admin` scope.